Knowing a Google service account's email is only half of what a Workload Identity Federation rule for the Claude API calls for. The rule should also pin the `sub` claim, an opaque number like `104892101234567890123` that identifies the account and that Google never reuses. That number can be looked up from the email by describing the account with the gcloud CLI and asking for only the `uniqueId` value, with your own account's address in place of the sample:

```bash
gcloud iam service-accounts describe inference-worker@my-project.iam.gserviceaccount.com --format='value(uniqueId)'
```